`MessageCreateParamsNonStreaming` lives in `anthropic.types.message_create_params` in the Anthropic Python SDK. With the Claude API's Message Batches API, which processes Messages API requests asynchronously, it builds the value of `params` for each batch entry. It takes Messages API arguments such as `model`, `max_tokens` and `messages`.

```python
from anthropic.types.message_create_params import MessageCreateParamsNonStreaming

params = MessageCreateParamsNonStreaming(
    model="claude-opus-5-6",
    max_tokens=16000,
    messages=[{"role": "user", "content": "Explain quantum computing basics"}]
)
```